A yes/no confirmation, a choice from a short enum, or a flat form asking for name, email and date does not need a custom widget in an MCP server. A spec-native mechanism that takes no UI code and works in any compliant host already covers them. That mechanism is elicitation, and the `build-mcp-app` skill in Anthropic's `mcp-server-dev` plugin tells developers to consider it first and to prefer it over a widget where it suffices.